`os.path.exists(DATABASE_PATH)` decides whether the Claude Cookbook guide "Text to SQL with Claude" (published September 23, 2024) builds its test SQLite database. When it is false, the Python code opens `sqlite3.connect`, runs the `CREATE TABLE IF NOT EXISTS` statements through `cursor.executescript`, and inserts 10 fixed departments and 200 randomly generated employees with `cursor.executemany`. An existing file means creation and population are skipped. This shortened version shows one table and two rows:

```python
import os
import sqlite3

DATABASE_PATH = "data/data.db"

if not os.path.exists(DATABASE_PATH):
    with sqlite3.connect(DATABASE_PATH) as conn:
        cursor = conn.cursor()
        cursor.executescript("""
        CREATE TABLE IF NOT EXISTS departments (
            id INTEGER PRIMARY KEY,
            name TEXT NOT NULL,
            location TEXT
        );
        """)
        cursor.executemany(
            "INSERT INTO departments VALUES (?,?,?)",
            [(1, "HR", "New York"), (2, "Engineering", "San Francisco")],
        )
else:
    print("Database already exists. Skipping creation and population.")
```